# Lab exercise: find out what fills a Python agent's input on the Claude API

**Goal.** Identify which input-side lever applies to your agent, starting from the `usage` object of a response.

**Step 1: log the input counts.** In an agent loop, most input tokens should be cache reads.

```python
usage = response.usage  # response from client.messages.create(...)
print("uncached:", usage.input_tokens)
print("cache writes:", usage.cache_creation_input_tokens)
print("cache reads:", usage.cache_read_input_tokens)
```

**Step 2: fix caching before anything else.** If reads are small next to the other two counts, check that caching is engaged and that the prefix is unchanged between requests. Prompt caching is the first lever to try: Anthropic measured a 4.8- to 7.2-fold cut on a research agent and 83% to 86% on a small triage agent, with faster responses and no quality cost. Cache duration is second. The 5-minute default cost 54% more than the 1-hour duration when 1 turn in 10 came after a pause, and about the same at 1 in 20.

**Step 3: trim what remains.** Input trimming took a further 21% to 26% off the triage agent's bill.

**Step 4: count your tools.** Tool search, which defers tool definitions, saved 45% with 500 definitions attached and 20% when a GitHub MCP server's toolset was deferred. Latency was neutral, accuracy stayed in the same range as without it, and tools that a task never needs carry no quality cost.

**Step 5: look for data files.** Routing them through code execution cut cost 92% on Anthropic's 25-question data task, ran faster, and raised correct answers from 7 to all 25. That figure was measured with prompt caching off, so measure it again on your cached agent.